Stopping a person's mod (a plugin built on a hooks module) from performing the model's call before permission is given requires knowing what the model asked for. In Claude Code, that knowledge covers the newest 256 calls from any loop, each recorded once its input is complete. The engine delivers it with a `tool.call` that executes nothing, fired beneath `turn.step`, so before `session.append` and inside forks as well, and again when a replayed call begins. The recipient is the built-in copy of the sec-default mod.